Plan mode and skill loading in Claude Code add their instructions to a request as conversation messages. Prompt caching matches the start of each request, the prefix, against recently processed content, and appended conversation messages come after that prefix. The instructions from these two features therefore leave the cached prefix intact. A model switch is a separate matter: `opusplan` can switch between Opus and Sonnet when plan mode is toggled, and that starts a fresh cache.